**Q: I'm thinking of building something like a Clubhouse alternative. Would the Zoom plugin's Video SDK skill even recognize that kind of request?**

Yes. The `build-zoom-video-sdk-app` skill, part of the partner-built Zoom plugin in Anthropic's knowledge-work-plugins repository, lists "clubhouse alternative" among its trigger phrases, along with "twitter spaces" and "audio-only room". The remaining triggers cover general video work: "custom video", "video sdk", "build video app", "video session", "video chat", "video call", "video conferencing", "custom video ui", "screen sharing", "virtual background" and "native video sdk". Audio-first products therefore appear among the triggers alongside camera-based apps.